# Troubleshooting role filters on `GET /v1/organizations/users`

These entries cover the `roles[]` query parameter and the `role` response field of the Claude API's List Users endpoint, which lists an organization's members.

**A filter written for one organization is being reused in another.**
Compare the values with the organization type. A Claude Enterprise organization accepts `user`, `owner`, `primary_owner`, `membership_admin` and `managed`. Console and API organizations accept a different set: `user`, `developer`, `billing`, `admin` and `claude_code_user`. A script that filters on `admin` in a Console organization is sending a value that Claude Enterprise does not list as accepted.

**Adding a second role made the list longer instead of shorter.**
That is how the filter is defined. Repeated `roles[]` values are combined with OR, so a member matches when their `role` equals any one of them. This request, for a Console or API organization, returns developers and Claude Code users together:

```bash
curl -G https://api.anthropic.com/v1/organizations/users \
    -d 'roles[]=developer' \
    -d 'roles[]=claude_code_user' \
    -H 'anthropic-version: 2026-10-21' \
    -H "Authorization: Bearer $ANTHROPIC_API_KEY"
```

**The client's parser does not recognize a `role` value.**
Each member comes back as an `OrganizationUser` object whose `role` field has the type `OrganizationRole`. That type has nine values: `admin`, `billing`, `claude_code_user`, `developer`, `managed`, `membership_admin`, `owner`, `primary_owner` and `user`. Code that knows only five of them was probably built around a single organization type, and it should cover all nine if it is used with both types.